**Pre-flight checklist for syncing a Claude organization marketplace from Git**

Repository syncing, available on Claude Team and Enterprise plans, fills a plugin marketplace from a private GitHub or GitLab repository. It fits plugins that several developers maintain or that need version-controlled updates. Work through these checks before connecting.

- [ ] **Features.** Cowork and Skills are both enabled for the organization.
- [ ] **Source types.** For a GitHub-synced marketplace, no entry in `marketplace.json` uses `npm`, `archive` or `command`. The supported set is smaller than Claude Code's: `github`, `url`, `git-subdir`, and relative paths. The simplest choice is a relative path to a folder in the marketplace repository:

```json
"source": "./plugins/my-plugin"
```

- [ ] **Private GitLab sources.** A `url` or `git-subdir` source may be private when it is on the same GitLab host as the marketplace repository. On gitlab.com, a matching host is not sufficient: the source also has to fall under the same top-level group or user namespace as the marketplace repository.
- [ ] **GitHub App.** For GitHub, the Claude GitHub App is installed in the repository. A missing installation is the thing to check when the repository doesn't show up.
- [ ] **Your access.** Your personal GitHub account can reach the repository. Your token is verified first, and sync operations afterward use Cowork's GitHub App installation token.

To connect a GitHub repository once these pass, open the "Marketplaces" tab in Organization settings > Plugins & skills, click "Add plugins," choose "Sync from GitHub," and type the name in owner/repo format, such as `acme-corp/claude-plugins`. Ad-hoc tools can stay in a separate manual marketplace of uploaded ZIP files, since both kinds can run in parallel.